**Deciding whether a Claude Agent SDK structured output run really worked**

A run can finish with no usable answer and still avoid every error subtype. For that reason, a Claude Agent SDK result counts as failed whenever `is_error` is `true` or the `structured_output` field, which holds the schema-validated data, is missing. These conditions apply even when the result message's `subtype` reads `success`, because that value means nothing more than the absence of an error subtype. In Python, with `message` as a `ResultMessage`:

```python
if (
    message.subtype == "success"
    and not message.is_error
    and message.structured_output
):
    print(message.structured_output)
```